**Can I validate skill IDs with a regex before listing versions?**

*The skill IDs I've seen look like `skill_01JAbcdefghijklmnopqrstuvw`. I was going to check prefix and length in my client before calling the versions endpoint. Good idea?*

I would skip that check. In the Claude API's List Skill Versions endpoint, `GET /v1/skills/{skill_id}/versions`, the `skill_id` path parameter is a string that uniquely identifies the skill, and the format and length of these IDs may change over time. A pattern built around today's shape could start rejecting valid IDs later, and a fixed-width storage column could turn out too short. Keep the ID as a plain string and place it in the URL path exactly as you received it.